Marek built a small tool server on his laptop and would like to try it from a real chat window before writing any client code of his own. Claude for Desktop fits, because it is an existing host for the Model Context Protocol (MCP): an application that launches and connects to MCP servers such as his.

Two things come before any configuration. The app has to be installed, and the latest version is available at https://claude.ai/download. Marek installed it months ago, so the second condition applies to him: an existing copy must be updated to the latest version before testing. Once Claude for Desktop is current, he adds his server under the `mcpServers` key of `claude_desktop_config.json`, saves the file and restarts the app.